Getting a worker in your own Managed Agents environment accepted by Claude Platform on AWS starts with dropping any Console-generated environment key, because the AWS endpoint does not take it. What the endpoint does accept from a self-hosted worker is either SigV4-signed requests under an IAM identity or an API key from the AWS Console. The remaining piece is a managed policy made for this purpose, and its exact name is `AnthropicSelfHostedEnvironmentAccess`.